A product designer at an online music lesson company has drawn branded buttons and a tailored layout for the embedded Zoom lesson room, and she wants them built in the first sprint. The developer hasn't yet got a teacher to start a lesson or a student to join one reliably. Which comes first?

The Zoom plugin in Anthropic's knowledge-work-plugins repository settles the order in its Meeting SDK Web Component View preflight runbook: "Choose default/full UI first, then move to custom UI after stable join/start." The advice belongs to the runbook's first step, confirming the integration surface. The condition for moving on is stable join/start, meaning that joining a meeting and starting one both work dependably. The team therefore begins with the default/full UI and schedules the designer's custom UI for after that point.